**We liked the old Claude in Slack. Can I set a channel to Legacy so it answers mentions the way it used to?**

That won't bring the answers back. In the **Claude Tag version** setting, **Legacy (disabled)** stands for the earlier per-user Claude in Slack, and a mention in a channel running it gets a notice or no reply at all instead of an answer. You also can't pick it freely. The option is listed only on a scope (the **Slack** page, a workspace, or a channel) that is still set to it on its own page. For working replies in channels, use **New**, which is Claude Tag with bundles, skills, and custom instructions applied.